`auto`, the `tool_choice` type that replaces forced tool use on Claude Opus 5.6, lets the model decide whether to call a tool. A call is therefore never guaranteed, and Messages API code needs a path for responses that carry no `tool_use` block. Marking tools with `strict: true` brings two more tasks: handle output that fails the tool's schema, and remove nonstandard schema keywords from the definitions.